**Turning off PR Steward on the Claude Ship page**

The **Claude Ship** page offers three ways to turn off PR Steward, the feature that pushes fixes to pull requests:

* **The organization**: click the **Steward** switch.
* **One repository**: click **Edit** beside it and set **Steward** to **Off**.
* **One author**: add their GitHub username to **Excluded users**.

Each stops PR Steward from starting on more pull requests. It keeps working for a time on those that already have the `claude-pr-steward-watching` label, and when you turn it off for one author, that time can be about a week.